Anthropic-provided tools on Claude Platform come in two kinds, separated by who does the executing. A server tool, such as web search or code execution, runs on Anthropic's infrastructure. A client tool, such as bash or the text editor, has a schema that Anthropic defines, while your application handles execution. A Claude API request declares either kind in its `tools` array, the same array that holds any user-defined tools.